Dealpuffin's listing in the Claude marketplace says the plugin lets founders "sync billing coupons (Stripe, Paddle, Polar)". Those three names are the billing providers it identifies for coupon syncing. Syncing coupons is one of several founder-facing functions the listing describes, next to listing products, publishing deals, attaching proof points and managing reviews.